Space and price are two separate complaints about tool definitions, the schemas that a Claude Platform agent is given for its tools. If the definitions crowd the context window, they can be withheld until Claude requests them, which is tool search. If resending them is expensive, they can be made cheaper on later requests without becoming any smaller, which is prompt caching. An agent with both complaints can defer definitions through tool search and spread the cost of those still loaded through caching.